**An `elicitation/create` request in URL mode for an API key**

`elicitation/create` with `"mode": "url"` directs a user to a secure URL where sensitive information can be provided outside the client, according to the Model Context Protocol (MCP) specification 2026-07-28. This request asks for an API key:

```json
{
  "method": "elicitation/create",
  "params": {
    "mode": "url",
    "url": "https://mcp.example.com/ui/set_api_key",
    "message": "Please provide your API key to continue."
  }
}
```

If the user consents, the client's result has no `content`:

```json
{
  "action": "accept"
}
```

Changing only `url` and `message` turns the same request into one that starts an OAuth authorization flow or a payment flow.